A QA tester refreshes the page halfway through an agent's long answer and expects half the reply to vanish. In the road trip planner quickstart from anthropics/claude-quickstarts, the page renders what streaming had rendered, and he asks how.

The browser opens one EventSource on `/api/stream`. That route is a thin proxy of the Claude Managed Agents session's SSE (server-sent events) tail, and it keeps the API key server-side. The browser owns reconnect.

On every connect, the client re-fetches the session's event log first. It has to, for two reasons: the Managed Agents event stream is a tail, not a replay, so it does not resend earlier events, and previews (the token-by-token fragments of a reply) are never persisted. Fetching the log before following the tail is the quickstart's entire resume mechanism.